A support engineer at a webinar company inherits three tickets about transcription. One customer's request was rejected for its format, another's large upload failed without leaving a trace in the app's logs, and a third got transcripts for only some files of a bulk job.

The fast decision tree in the Scribe runbook, from the partner-built Zoom plugin for Claude, covers each one. A schema error from Zoom Scribe fast mode, the single-file mode, means a wrong request body or config fields. A `413 Request Entity Too Large` returned before the app logs anything is a reverse proxy limit, not Scribe, so he looks at the proxy. For missing transcripts on some files, the runbook says to inspect this path before re-submitting the whole batch:

```
/jobs/{jobId}/files
```